Before sharing a plugin with his colleagues, Devon used to read every hook command by eye, looking for packages launched without a pinned release. His plugin for Claude Code had a hook that started a linter through `npx` with only the package name, and he had missed it twice during these manual reviews.

The command `claude plugin validate` can now point this out. On January 5, 2027, Claude Code 2.1.359 added a note to `claude plugin validate` for hooks that run `npx` without an exact version. Devon runs the validation on his plugin, reads the note, and edits the hook so that its `npx` call names an exact version of the linter. The note concerns hooks specifically, and the thing it looks for is the missing exact version in the `npx` call.